**Q: Claude Code via Microsoft Foundry: which env var, and who runs it, Microsoft?**

Set `CLAUDE_CODE_USE_FOUNDRY` to use Claude Code on Microsoft Foundry. As for the operator, this provider is Anthropic-operated.

Being operated by Anthropic doesn't give Foundry the feature set of a Claude subscription. It counts as its own provider in Claude Code. The CLI, the Agent SDK, and the VS Code and JetBrains extensions work there, as do web search, GitHub Actions, and GitLab CI/CD. Fast mode and Channels are unavailable on Foundry, and MCP tool search isn't supported on Foundry deployments hosted on Azure.